**Can one range helper handle both PDF and transcript citations?**

*I send Claude slide-deck PDFs plus call transcripts as custom content documents. I assumed every location counts from zero.*

Only the transcripts do. In Claude API citations, page numbers are the exception: they are 1-indexed. Content block indices for custom content documents, where you supply your own blocks and the API does no further chunking, are 0-indexed and point into the `content` list that you provided in that document.

What the two share is an exclusive end. A page range from 2 to 4 means pages 2 and 3. A block range from 2 to 4 means the third and fourth entries in your `content` list. A shared helper works if it subtracts 1 from page numbers before indexing a zero-based list of pages.